A program that runs slow tools in the background for Claude has to send its own Messages API requests, handle each response, and return tool results itself. The reason is a gap in SDK support: async tools, the feature behind background tool calls, wait calls and late results, cannot be driven by the SDK's tool runner. Choosing async tools on Claude Platform thus means replacing the tool runner with a custom loop.